**`helm upgrade` or `cma-server-admin`: one tool for each kind of environment key**

`helm upgrade` and `cma-server-admin` cover different environment keys in self-hosted Claude Managed Agents on Kubernetes. Running the server chart's `helm upgrade` in the last 60 days of the key that the Helm charts created renews that key and no other. `cma-server-admin`, the admin CLI at the top of the release archive, is how you replace a key that you created yourself for your own workers. The charts never renew such a key.